Making an AI assistant faster and cheaper while keeping state-of-the-art quality was the goal one company's co-founder, Simon Last, described when Anthropic announced prompt caching for Claude. His company was adding the feature, which caches reusable context between API calls, to the Claude-powered parts of its assistant. The company was Notion, and the assistant was Notion AI.